Students taking the Delulus Productions filmmaking course can get guidance on their coursework through a plugin for Claude. The help covers story and the Script Draft, characters, directing and performance, and it extends to editing and video prompts. This plugin is called Delulus Director, and its Claude marketplace page is claude.com/marketplace/plugins/delulus-director.